**Q: What row-level sanity checks does data-consolidate run?**

The `data-consolidate` skill in the Claude for Manufacturing plugin runs integrity checks on every row, in code. They cover:

- **The sign of a quantity.** NetSuite writes sales order and fulfilment lines as negative, and Infor M3 writes them positive.
- **Downtime events.** The check catches an event that ends before it starts, or whose duration disagrees with its own start and end.
- **NCRs (nonconformance reports).** The check catches one whose part or date disagrees with the production work order it cites.

Each failure becomes a named value in the row's `integrity_flags`. Failures are counted and reported, and none is fixed silently. The detail is under *Integrity checks* in `reference/join-keys.md`.